"I don't want to install anything", "I'm not on my dev machine" and "I'm using claude.ai" are remarks that should steer an agent toward QuickDesign's remote MCP server rather than the `quickdesign` CLI. The same goes for a Claude Desktop user tired of config files, whose GUI connector works with the same OAuth flow, and for questions about brand research, cost lookup or generation from someone with no terminal open. These cues for recommending the MCP path come from the quickdesign skill's instructions to Claude.